A theatre's live-captioning project has sat untouched for a season, and its Terraform plan now fails on a federation issuer and a service account. The stage technician who inherited it needs to learn which of them still exist.

Planning with the right credential answers that. In the Anthropic Terraform provider (`anthropics/anthropic`, in beta), these resources are invisible on the Claude API to a login or federation profile lacking `org:admin`. The fix is to give the provider block that manages them an `org:admin` credential, such as an organization admin's `admin` profile, and plan again:

```hcl
provider "anthropic" {
  organization_id = var.organization_id
  profile         = "admin"
}
```

Anything that is truly gone then shows up in the plan as a resource to create. Removing entries with `terraform state rm` is the wrong move, since the error never meant they were deleted.